Claude in Chrome lets Claude use a member's browser, and a Claude Enterprise customer-managed encryption key (CMEK) encrypts it. Its setting is reached from the Claude in Chrome item under **Organization settings** in claude.ai (`claude.ai/admin-settings/browser-extension`). Computer access is different: it lets Claude use a member's computer in cloud runs of scheduled tasks and in web or mobile chats, and it can't be turned on under CMEK. Chats in Claude Desktop on that computer aren't governed by the Computer access setting.